Matching user profiles are a condition for attaching your own Amazon S3 bucket to a workspace under Enterprise Frontier Safeguards, which is in beta. The same profile on both sides works, and so does no profile on either side. A profile on only one of them, or two different profiles, makes the Claude Admin API reject the attach with `storage_profile_mismatch`. Follow the instructions in the `message` that accompanies the error.